A management consultant is preparing a workshop and needs real cases of one company handing substantial jobs to AI across several departments. She also wants to know which AI does the heavy work.

Asana, whose AI agents are called AI teammates, offers such a set. According to Anthropic's September 29, 2026 article on how Asana builds human-agent teams, Claude powers any agentic work at Asana that generates documents or runs complex tasks. The article gives three examples from different teams:

- Answering product questions that sellers and customer success staff post in a shared Slack channel.
- Briefing executives on at-risk renewals through a daily digest from an agent called At-Risk Renewal.
- Planning engineering cycles with Command by Asana, a product for managing large engineering teams.

The consultant can present one case each from field support, customer experience and engineering.